**Q: We keep a few plugins inside our skills folders. I assumed turning off user marketplaces in Claude Desktop only blocked marketplace installs, but their hooks stopped running with no warning. Is that a bug?**

It was an intended breaking change. In Claude Desktop v6.28899.2 (2026-11-19), for third-party deployments, turning `userPluginMarketplacesEnabled` off also meant that plugins kept in skills folders usually no longer loaded. Their hooks and servers stopped as a result, and the `/plugin-authoring` command was off too.

Plain skills in those folders still loaded. The missing warning was expected in many cases: only a local session that had such a folder and no launcher showed a notice about it.